**Managing an agent's instructions like code**

So that several teammates can revise the on-call agent's behavior and handle changes the way they handle code, Anthropic's Continuous Integration team commits the agent's instructions to a GitHub repository. The contents cover routing, policies and a lessons-learned log that is part of a self-improvement loop. The format is markdown files kept as skills, and they serve as the standing instructions for the team's Claude Tag on-call agent, per engineer Sachin Malhotra in August 2026.